**Client-side MCP helpers as the route around a disabled connector**

The client-side MCP helpers are Anthropic SDK functions that convert between Model Context Protocol (MCP) types and Claude API types for applications that manage their own MCP client connection. They stay usable after an admin disables the beta MCP connector, because **Allow access to the MCP connector** has no effect on MCP clients that a developer runs. In Python they ship in the `mcp` extra, which needs Python 3.10 or later:

```bash
pip install "anthropic[mcp]"
```

The Rust SDK is the exception, as it has no client-side MCP helpers.